**Reporting a failed or silent custom tool to a Managed Agents session**

A custom tool run by your client may raise an exception or return an empty string, and the Claude Managed Agents reference loop for Python (asyncio, Python 3.11+, `anthropic` 2.19.0+) still answers the call in both cases. An exception becomes a text message with `is_error` true, while empty text is swapped for "(no output)". Either way the reply names the tool-use event's ID in `custom_tool_use_id` and is sent over the beta sessions API as a `user.custom_tool_result` event.

```python
{
    "type": "user.custom_tool_result",
    "custom_tool_use_id": call.id,
    "content": [{"type": "text", "text": f"Tool failed: {error}"}],
    "is_error": True,
}
```